Keeping UI state robust in a Zoom Video SDK React Native app requires an event-driven design, in which event listeners are routed to state. This requirement, together with an Event Handling Pattern example page about listener-to-state routing, is found in zoom-video-sdk-react-native, one of the skills of the partner-built Zoom plugin in the anthropics/knowledge-work-plugins GitHub repository.